**What's the smallest curl call to check that the Compliance API Activity Feed works for us?**

Ask for one activity, sending your key and the API version as headers:

```bash
curl --fail-with-body -sS \
  "https://api.anthropic.com/v1/compliance/activities?limit=1" \
  -H "x-api-key: $ANTHROPIC_COMPLIANCE_ACCESS_KEY" \
  -H "anthropic-version: 2026-10-21"
```

Setting `limit=1` caps the response at a single entry, and the feed, which lists your organization's activity, puts the newest first. The key must carry the `read:compliance_activities` scope.

Two platforms differ. On Claude Models on Google Cloud (Anthropic managed) and on Claude Platform on AWS, you use that platform's base URL and credentials instead of a key.